**I was going to use our Admin API key to create a `wag` credential for Claude Managed Agents, since it seems the most powerful. Will that work?**

It won't. Admin API keys aren't supported for setting up workload authorization grants (WAG), the by-request beta on the Claude API that lets an agent call an OAuth-protected MCP server under its own identity. Authenticate in one of three other ways: CLI sign-in, Workload Identity Federation, or a Developer API key.

You also need permission to create vaults and credentials in the workspace where your agents run. Which role provides it depends on the workspace. In the Default Workspace, the `developer` organization role has this permission. In any other workspace, it comes with the Workspace Developer role.